**My colleague's key returns `verified_domains` from the effective settings endpoint and mine doesn't. Same organization. Why?**

Your key may be restricted to a single organization. In the Anthropic Compliance API response from `GET /v1/compliance/organizations/{organization_id}/settings`, five settings describe the whole parent organization:

- `verified_domains`
- `identity_providers`
- `organization_creation_blocked`
- `connector_domain_guard_enabled`
- `centralized_management_enabled`

They are returned only to API keys that are not restricted to a single organization, so reading them requires such a key.

Once you can see them, note a dependency between them: `organization_creation_blocked` and `connector_domain_guard_enabled` are true only while the parent organization has a verified domain. Without one, neither of those two settings will be true.